To describe a research project aloud in one minute, a scientist can start with "I'm working on [problem] because [why it matters]", move to "Current approaches are limited by [gap]", continue with "My angle is [approach] which is novel because [what's new]" and finish with "This will [impact] and I have [advantage]". Rehearsal continues until delivery feels natural, passionate and memorable. This template is the elevator pitch from Skill 8, Integration and Synthesis, in the scientific-problem-selection skill of the Bio-Research plugin.